A legal-intake startup uses Claude to sort incoming inquiries by practice area. To test it, an engineer pasted the system prompt into a separate script and wrote a fresh Claude API call there. Weeks later the script reports good scores while the live product misroutes inquiries, because a colleague changed the production prompt and added a tool that the script never received.

The script is an eval runner, the piece that executes the app against each test input. For a Claude application, the runner must call the application's actual entry point. Rebuilding the Claude call from scratch inside the eval silently diverges from what production does, so the scores describe something other than the product. The fix is to delete the duplicated call and have the runner invoke the same function that production uses to sort an inquiry.